A machine that reaches Claude over both IPv4 and IPv6 needs a range for each on its organization's IP allowlist, since a range for one protocol does not cover the other. This matters for the system that manages the list too. Whenever the allowlist is on, its reads and writes must originate from a listed address when it calls `/v1/organizations/ip_allowlist`, the beta IP allowlist endpoint of the Admin API.